**Tag key names and values: who can see them**

A tag key is the category that a Claude Enterprise project tag reports on, such as `cost_code`, and a value is the code stored under it, such as `CC-4410`. Both parts are visible to everyone in the organization. For that reason, sensitive information belongs in neither the name of a tag key nor any of its values. Keep this in mind when an owner creates tag keys in claude.ai and when a system adds values through the Admin API for project tags, which is in beta.